`peer react@"^18.0.0"` is an error listed among the common issues for the Zoom Video SDK UI Toolkit in the Zoom plugin's `ui-toolkit/web` skill. The fix it gives is to use the React version required by the installed UI Toolkit package. That version is found by checking the package's peer dependencies, and React 18 is the common case.